**Q: We turned on a federation rule for a workspace and now want it off for just that one. Which call does that?**

Use the Claude API's Remove Federation Rule Workspace endpoint, which is in beta. It disables a workload identity federation (WIF) rule for a single workspace. The request is a DELETE that names both the rule and the workspace in its path:

```
DELETE /v1/organizations/federation_rules/{federation_rule_id}/workspaces/{workspace_id}
```

Put the rule's ID in place of `{federation_rule_id}` and the ID of the workspace you want it disabled for in place of `{workspace_id}`. The call needs an OAuth access token with the `org:admin` scope, and an Admin API key is not accepted.